An engineer has a sales-operations assistant that reaches the company's CRM through an MCP server, draws on packaged task instructions, and lets Claude invoke tools from code. Management wants billing on AWS, so he is scoping a port to Amazon Bedrock.

Three pieces of agent infrastructure are missing from the `bedrock-mantle` endpoint of Claude in Amazon Bedrock: Agent Skills, the MCP connector and programmatic tool calling. Any part of the assistant that depends on one of them needs a redesign before it can call `/anthropic/v1/messages` on that endpoint. Ordinary tool use is supported on `bedrock-mantle`, so it remains a building block for the CRM connection.

These limits describe `bedrock-mantle` only. Claude Managed Agents on Amazon Bedrock has its own endpoint and its own set of differences, which the engineer has to evaluate separately.